An esports team's analyst has a powerful Windows gaming PC sitting idle overnight. He would like it to host a match-review agent that keeps notes on opponents from one week to the next.

The note-keeping maps to memory stores in Claude Managed Agents (beta), but that PC is the wrong host for them. In a self-hosted sandbox, your worker process downloads each store into the sandbox and syncs edits back. To open memory files, the worker requires `O_NOFOLLOW`, so the host needs a POSIX filesystem, and Windows hosts are not supported.

He should pick a host with a POSIX filesystem instead, preferably a case-sensitive one, as Anthropic recommends, and give it a writable `/mnt/memory`. A Mac is possible with extra setup for `/mnt`, though macOS volumes are case-insensitive by default, so memory paths that differ only in case collide there.